**Q: Is there a single off switch for a Claude Code mod that recolors the Desktop app's Code tab? I've collected a few from different places.**

The way to turn one off depends on where it came from:

* **Claude wrote it**: move its directory out of the mods folder of the session where Claude wrote it.
* **You put it under `~/.claude/skills/`**: move its directory, such as `~/.claude/skills/paper/`, to a place outside `~/.claude/skills/`.
* **You installed it**: disable or uninstall its plugin from **Manage plugins** in the Desktop app. If **Manage plugins** isn't shown and you have the Claude Code CLI, you can disable or uninstall a marketplace plugin from your shell.

Afterward, start a new local session in the Code tab. If colors remain, search **Settings** for `code appearance` and select **Remove colors**.